If audit events from a Claude apps gateway show the load balancer's IP, `access_control` lists are checked against that same IP, and developers all count toward one per-IP sign-in limit, the load balancer's ranges are probably missing from the gateway config. These effects last until the ranges are added. For a load balancer that appends client addresses to `X-Forwarded-For`, the fix is to put its source ranges in `listen.trusted_proxies`.